Briefing: availability and commands for Claude Code agent view

What it is: Agent view is a feature of the Claude Code CLI that shows a user's Claude Code sessions on one screen.

When it was announced: Anthropic's changelog entry saying that agent view was available is dated May 11, 2026. That entry carried the label Beta, and its text called the feature a research preview.

Which plans include it: The research preview covers Pro, Max, Team, Enterprise, and Claude API plans.

How to reach it: Anyone already working in a session can press the left arrow to open agent view, and this works from any session. Running `claude agents` in the CLI opens the same view.

How sessions get to the background: Two commands do this, and the choice depends on whether the session already exists. For a session that is already open, `/bg` sends it to the background. For a session that has not started yet, `claude --bg` starts it in the background.

Command summary:

```
claude agents   # opens agent view
claude --bg     # starts a session in the background
/bg             # sends an existing session to the background
```